**Does Claude write the risk assessments for YMCA South Australia's Children's Services sites?**

No. Regan Marshall, IT Manager at YMCA South Australia, explained in Anthropic's case study that each Children's Services site has a handful of risk assessments, which must meet specific criteria from legislation and also be tailored to the physical location. The organization built a Claude skill that reads a draft risk assessment, compares it to the legislation and determines whether the controls are specific enough to that site. It returns coaching questions that address the gaps instead of a finished assessment. In Marshall's words, "The director of the site still needs to do all the work; they have just been provided direction."